The head of a small research desk plans to run several agents against one large collection of filings and worries that one will wait on another or write over a neighbor's report. The Archil EDGAR demo in anthropics/claude-quickstarts handles this with Archil's shared mode, which lets many sandboxes read one disk at once.

In shared mode the mount is read-only until a path is checked out, and `archil checkout` gives one client exclusive write access to that path. For each session the demo runs `archil mount --shared` and then `archil checkout reports/<session>`.

Since each session checks out only its own `reports/<session>/` directory, analysts never block each other, and they cannot overwrite the data or each other's reports. Archil's sharing disks page, at docs.archil.com/concepts/sharing-disks, covers the model.